A nightly job that Samuel maintains runs Claude Code from a script, with the sandbox on. Some nights a dependency download fails, and he can't tell which website was unreachable. His workaround has been to rerun the task by hand and watch for errors.

The job uses `claude -p`, and Claude Code 2.1.361 (January 6, 2027) changed `claude -p` to list the sites that the sandbox blocked in `permission_denials`. On that version, Samuel can read `permission_denials` after a run to see which sites the sandbox stopped, then decide whether each block was intended.

To confirm that the machine running the job has the release, he checks the installed version there:

```bash
claude --version
```